CORS, the browser's cross-origin permission mechanism, is needed on every URL that a bootstrap handler returns to the Claude for Office add-in, and not just on the handler itself. A bootstrap handler is the organization's HTTPS endpoint for per-user config. The add-in makes its fetches browser-side from the Office taskpane, so each response needs this header:

```
Access-Control-Allow-Origin: https://pivot.claude.ai
```

It is easy to ship a working handler that returns presigned skill URLs from a bucket with no CORS config. In that case the skills never load.